`response.content` is the full list of blocks in a Claude Messages API response, thinking blocks included. In a tool loop that uses thinking, the Python SDK code appends this list whole to the conversation as the assistant message, and does so before adding the tool result:

```python
# Send the response back whole, thinking blocks included
messages.append({"role": "assistant", "content": response.content})
```

Passing it along intact means Claude's thinking blocks return to the API unchanged on the next request.